**Beta headers: access and four caveats**

Beta headers, sent as `anthropic-beta`, give Claude API requests access to experimental features and new model capabilities before those join the standard API. Four caveats apply to anything enabled this way. A beta feature may receive breaking changes, which come with notice. It may be deprecated or removed. Its rate limits or pricing may differ. It may also be unavailable in some regions.